Touring musicians need a flight and a room in every city, and a band manager's app hands both tasks to one agent. The developer locked down the flight function's arguments but left the hotel function loose.

Strict tool use on the Claude API is set on each tool definition, so both tools in the request get `"strict": True`. With the Python SDK and `claude-opus-5-6`:

```python
import anthropic

client = anthropic.Anthropic()
response = client.messages.create(
    model="claude-opus-5-6",
    max_tokens=1024,
    messages=[{"role": "user", "content": "Get 4 of us from Chicago to Lisbon on June 1, 2026, with a hotel"}],
    tools=[
        {
            "name": "search_flights",
            "strict": True,
            "input_schema": {
                "type": "object",
                "properties": {
                    "origin": {"type": "string"},
                    "destination": {"type": "string"},
                    "departure_date": {"type": "string", "format": "date"},
                    "travelers": {"type": "integer", "enum": [1, 2, 3, 4, 5, 6]},
                },
                "required": ["origin", "destination", "departure_date"],
                "additionalProperties": False,
            },
        },
        {
            "name": "search_hotels",
            "strict": True,
            "input_schema": {
                "type": "object",
                "properties": {
                    "city": {"type": "string"},
                    "check_in": {"type": "string", "format": "date"},
                    "guests": {"type": "integer", "enum": [1, 2, 3, 4]},
                },
                "required": ["city", "check_in"],
                "additionalProperties": False,
            },
        },
    ],
)
print(response)
```

Each tool keeps its own `input_schema`, `required` list and `"additionalProperties": False`. When the stop reason is `tool_use`, every call's `input` follows its tool's schema and the `name` is valid.